**Timeline of a run: Step 2 of the clinical-trial-protocol skill**

This sequence follows the "Clinical Protocol Foundation" subskill of clinical-trial-protocol, a Claude Code skill in Anthropic's anthropics/healthcare GitHub repository, for a run in which the user did not supply a custom protocol template.

1. **Load.** Claude reads two waypoint files, the intervention metadata and the clinical research summary, from the `waypoints/` directory.

2. **Find a template.** It lists the `.md` files in `assets/`. A lone template is adopted without asking, while several templates prompt a numbered list for the user to choose from. If the directory holds none, and the user provided none, the run ends with an error message.

3. **Record the choice.** Two fields are saved in `waypoints/intervention_metadata.json`:

```json
{
  "protocol_template": "assets/[name].md",
  "template_source": "directory"
}
```

   Had the user supplied a template, `protocol_template` would hold the user-provided path and `template_source` would read "user_provided".

4. **Read.** Claude reads the NIH template and the shared guidance.

5. **Build the title page.** This cover page precedes Section 1 and resembles industry-standard protocols such as pharmaceutical company protocols. Its seven parts are the metadata table, protocol identifier, confidentiality statement, sponsor information, full title, regulatory identifiers, and a footer carrying the identifier, version, date and confidentiality marking.

6. **Synthesize.** Content for Sections 1-6 is written for the specific intervention.

7. **Save.** The title page and Sections 1-6 are written to a new waypoint file, and a protocol metadata tracking file is created.